**Switching models in Anthropic's Agent SDK workshop**

For the highest quality among the models that Anthropic's Python Agent SDK workshop lists, pick `claude-opus-4-6` and accept that it is slower and costs more. For the most speed, or for sub-agents (workers invoked by the main agent), `claude-haiku-4-5` suits. The fast, cheap default is `claude-sonnet-4-6`. Other model IDs work too, provided your API key has access to them. The change is made in `config.py`, by editing `MODEL`:

```python
MODEL = "claude-opus-4-6"
```